A vineyard-management app wants Claude to test whether rainfall predicts grape yield, plot the trend and solve a small blending equation symbolically. The developer has started building a separate statistics service for the job.

That service isn't needed, because the Claude API's code execution tool gives Claude a sandboxed Python 3.11 environment with these libraries pre-installed:

- Data science: pandas, numpy, scipy, scikit-learn, statsmodels
- Visualization: matplotlib, seaborn
- Math and computing: sympy, mpmath
- Utilities: tqdm, python-dateutil, pytz, joblib

Here statsmodels suits the regression, seaborn the plot and sympy the equation. A Python SDK request:

```python
client = anthropic.Anthropic()

response = client.messages.create(
    model="claude-opus-5-6",
    max_tokens=4096,
    messages=[{"role": "user", "content": "Rain mm: 410, 520, 610. Yield t: 6.1, 7.0, 7.4. Regress with statsmodels."}],
    tools=[{"type": "code_execution_20250825", "name": "code_execution"}],
)
```

The container has no internet access, so Claude can't install anything beyond the pre-installed libraries.